A freight quoting agent mixes tools that its own code runs with tools that the API runs. Its history builder has a single rule for both kinds: copy the call, then attach an answer. After a streamed reply switched models midway, that rule stopped being correct.

Under server-side fallback, a Claude API beta (header `server-side-fallback-2026-07-01`), a `fallback` block marks where another model took over. Calls that come before the last such block need two rules when the assistant turn is sent back. A client call, the `tool_use` block, is left out, and no `tool_result` is sent for it. A server call, the `server_tool_use` block, is kept together with its result and is left out only when it has no result. Calls after the last `fallback` block are kept whatever their type. This sorting matters only after a refusal partway through a stream.